Before a bank's reviewers raise any questions, a business can look over its own statement as they might. The result is a list of payments that the bank may ask about, each matched to the document explaining it or marked 'not found'. The Claude marketplace plugin Orla Finance Ai Recipes offers this advance reading through its skill called orla-recipe-bank-eyes-check.